In a pull request for a trivia-quiz generator, one changed line makes Claude write question sets more quickly. The reviewer leaves a comment: does this send traffic to some other service, and is data retention handled differently there?

The line sets `speed: "fast"`, which turns on fast mode, Claude Platform's option for up to 2.5x higher output tokens per second at premium pricing. Fast mode uses the same Messages API endpoint with faster inference, so the request goes where it went before.

Fast mode is also eligible for zero data retention (ZDR), and ZDR applies regardless of the speed setting. Moving a request between standard and fast speed does not affect it. One exception belongs in the reply to the reviewer: ZDR restrictions apply to the models that Anthropic designates as Covered Models.